The checkout button on a staging site does nothing when clicked. The front-end developer working on it has been copying red error lines and failed request details into a chat window, one paste at a time, and keeps leaving out the line that matters.

Claude in Chrome, the browser extension available on the Pro, Max, Ultra, Team, and Enterprise plans, removes the copying. It can read browser console output directly, including errors, network requests, and DOM state, meaning the current structure of the page. She opens the staging page in Google Chrome, clicks the Claude icon in the toolbar to open the side panel, and asks Claude to check the console and requests for the failing button. She can then identify and debug the issue without leaving the browser.